Preparing a reference list involves several jobs: turning raw identifiers such as DOIs and ISBNs into structured bibliographic metadata, putting each citation into the required style, exporting the references to a bibliographic file format, and checking the cited works. The checks may cover retraction status, open-access availability and verification that a citation matches its real record. In the Claude marketplace, an MCP (Model Context Protocol) plugin that covers all of these jobs is listed under the name Scholar Sidekick.